# HTTPS Clients Inside the srt Windows Sandbox: Which Work and Which Fail

Whether a tool can make an HTTPS request inside the Windows (alpha) sandbox of Anthropic Sandbox Runtime (`srt`) depends on whose TLS stack it uses. Sandboxed processes run under a write-restricted token, and Windows does not hand TLS credentials to a restricted token. Any client that relies on Schannel, the operating system's TLS stack, therefore cannot complete a handshake. Clients that carry their own TLS stack keep working.

| | Uses the Windows TLS stack | Brings its own TLS stack |
|---|---|---|
| Result in the sandbox | The HTTPS handshake cannot complete | Works |
| curl | `System32\curl.exe` | msys2 / Git for Windows `curl` built with OpenSSL |
| git | git with `http.sslBackend=schannel` | Git for Windows on its OpenSSL backend |
| Languages and shells | PowerShell `Invoke-WebRequest` / `Invoke-RestMethod`, .NET `HttpClient` | Node, Python, Java, Go programs |
| Other tools | `dotnet restore` / NuGet, `winget`, cargo, anything else built on WinHTTP, WinINet or Schannel | |

Cargo falls in the failing column because its bundled libcurl uses Schannel on Windows. No workaround exists inside the sandbox for that column, so such a tool has to be run outside it.

The working clients take their trust roots from environment variables. Git for Windows works because the sandbox steers it to OpenSSL by setting `http.sslBackend=openssl` in the git config that it injects.

That steering changes where git looks for certificates. On the OpenSSL backend, git reads a PEM bundle and not the Windows certificate store. A host that does not terminate TLS itself, and whose network path needs a root certificate found only in the store (a TLS-inspecting corporate proxy is one case), must supply that root by pointing `GIT_SSL_CAINFO` at a PEM bundle that contains it.